Some Claude models in a multi-model route are free to have a prompt and tool set of their own, as long as these don't change from one of their turns to the next. The freedom ends where one model reads another's thinking blocks and verifies the conversation behind them. For those two, a stable but different prompt still counts as a change under the Claude API's prefix check, so both must be sent the same `system` and the same `tools`.